# Design note: how the Excel Demo is organized

Anthropic's Excel Demo shows the Claude Agent SDK working inside a desktop application for spreadsheets. It is sample code for local development, not something to deploy to production or run at scale, and its folder layout is a good map of what can be learned from it.

```
excel-demo/
├── agent/
│   ├── create_workout_tracker.py
│   └── create_budget_tracker.py
├── src/
│   ├── main/
│   └── renderer/
└── package.json
```

The desktop application, which is built with Electron, lives under `src/` in two folders. `src/main/` contains the Electron main process, and `src/renderer/` contains the user interface, written as React components. `package.json` sits at the project root.

Python code has a separate home. The `agent/` folder holds the Python examples along with the Excel agent setup. In addition to the two tracker scripts shown in the tree, the examples extend to custom spreadsheet generation with styling, borders and conditional formatting. The Python library used is openpyxl.

Three lessons that the project demonstrates relate to this layout:

1. It shows how to integrate the Claude Agent SDK with a desktop application, and the Electron and React code of that application is under `src/`.
2. It shows how Python scripts can generate complex spreadsheet structures, and those scripts are in `agent/`.
3. It shows how Claude can assist with organizing data and designing spreadsheets.

A developer changing the interface would open `src/renderer/`, while one studying conditional formatting would open `agent/`.